Extended prompt caching, the 1-hour cache option that Anthropic announced for the Anthropic API on May 22, 2025 at an additional cost, lets customers give Claude extensive background knowledge and examples. Anthropic said it reduces costs by up to 90% and latency by up to 85% for long prompts. In Anthropic's account, this makes it practical to build agents that maintain context over extended periods while handling multi-step workflows, analyzing complex documents or coordinating with other systems.